**Q: Is there a way to post to Pinterest straight from Claude?**

Yes. MakeBox for Pinterest, a plugin listed in the Claude marketplace, creates, publishes and schedules Pinterest Pins from inside Claude. It handles three kinds of Pin: single images, carousels and videos. Each Pin can come with an SEO title, a description and alt text. On the question of control, the MakeBox for Pinterest listing says "You approve every Pin," so by the plugin's own description a Pin is published or scheduled only after you have agreed to it.